**Q: I fork long conversations a lot in Claude Code. Does the forked session throw away the prompt cache I built up?**

Claude Code 2.1.257 improved `/fork` so that the new background session keeps the original conversation's prompt cache. The fix lies in how the forked session receives its worktree briefing. Previously the briefing came as a change to the system prompt. From 2.1.257 it arrives as a message instead, and that is what lets the cache carry over. So on that release, running `/fork` on a long conversation gives you a background session that retains the cache from the conversation that it came from.